To get a vertical 9:16 clip in which the subject of a reference image speaks a user's script with no music score, subtitles or on-screen text, Claude can follow this prompt pattern:

```
@Image1 in the same setting. Standing at the kitchen counter.
The person says: "<full script verbatim>".
No music score. No subtitles or on-screen text.
Vertical 9:16 format.
```

Here `@Image1` stands for the reference image and is followed by a description of the setting, and the placeholder in quotes is replaced by the whole script, unedited. The pattern is the gender-neutral default given in `script-and-duration.md`, a reference file of the QuickDesign skill.